At a ski resort operator, the cloud team grants all access through AWS roles and defines all resources in code. A developer proposes an agent that plans snow-grooming shifts, and the team asks whether it can fit both habits.

Claude Managed Agents launched in beta on Amazon Bedrock on December 1, 2026. AWS operates it and bills the usage, and AWS IAM controls access, which answers the first half.

For the second half, the Claude Platform Terraform provider followed in beta on December 3, 2026, under the Terraform Registry source address `anthropics/anthropic`. On Claude Managed Agents on Amazon Bedrock, it could manage agents, memory stores, and memories. The grooming agent and its memory can therefore be defined in code. The scope is different elsewhere: on Claude Platform on AWS and Claude Models on Google Cloud (Anthropic managed), the provider could manage many of its resources.